**Why do the two memory write calls look so different?**

*New here. In the Python SDK for Claude Managed Agents, one write call wants a path and the other wants an ID. What's the logic?*

They address memories differently because they do different jobs. `memories.create` makes a new memory, so you say where it goes with a `path`. `memories.update` mutates a memory that already exists, so you identify it by its `mem_...` ID.

```python
mem = client.beta.memory_stores.memories.create(
    store.id, path="/glossary.md", content="ARR means annual recurring revenue."
)
client.beta.memory_stores.memories.update(
    mem.id, memory_store_id=store.id, content="ARR: annual recurring revenue."
)
```

A `path` passed to `update` is a new name for the memory and doesn't select which one to change. Creating on an occupied path, or renaming onto one, returns `409` (`memory_path_conflict_error`). Memory stores are in public beta.